**Allowing, postponing, or silencing computer use in Claude Code**

To stop the Claude Code CLI from asking about screen control in any project, answer **Turn off**; the question stays away until computer use is enabled through the `/mcp` menu. To postpone the decision and leave Claude Code free to ask later, answer **Not now**. To permit the feature across all projects, apart from those where it was disabled in `/mcp`, answer **Turn on**. These are the choices in the **Turn on computer use?** prompt that can appear mid-task on macOS 14 or newer. Team and Enterprise plans have the feature in public beta.